**The type guard rule in the workshop's TypeScript code style**

The TypeScript Code Style rules in the CLAUDE.md of the Eval-Driven Agent Development workshop (anthropics/cwc-workshops) say never to add an explicit type guard signature to a predicate. The forbidden form annotates the callback with `x is Foo`:

```ts
.filter((x): x is Foo => x !== null)
```

The preferred form leaves that annotation out:

```ts
.filter((x) => x !== null)
```

The stated reason is that the latest TypeScript versions infer type guards, and that the plain version is more type safe.